`param.SetJSON`, available in the Anthropic Go SDK since v1.20.0, attaches raw JSON to a parameter struct. Once it has been called on a `MessageNewParams`, the SDK sends that JSON to the Claude API in place of the struct's body fields. This remains true even if you change one of those fields. Below, `b` is stored request JSON and `params` is an `anthropic.MessageNewParams`:

```go
param.SetJSON(b, &params)
params.MaxTokens = 2048 // the attached JSON is still what gets sent
```